`CLAUDE_CODE_DISABLE_EXPERIMENTAL_BETAS` stops Claude Code from sending pre-release capability headers and body fields. It is a conditional variable in an LLM gateway rollout. An administrator includes it when the gateway forwards requests to an Amazon Bedrock or Google Cloud's Agent Platform upstream that rejects beta fields.